Every Monday, Claude posts a digest for a product launch that ended months ago. Hoping to silence it, the support team's administrator, Felix, deleted the stored record where the digest ran. He isn't sure whether next Monday's post is cancelled.

It may still arrive. The digest is a Claude Tag routine, a scheduled task set up in Slack, and deleting a session through the Compliance API doesn't delete a routine that runs in that session. The routine can continue in a new session, or be paused or turned off. Felix can check the channel's routines in the **Scheduled work** tab. To end the digest, an Owner deletes the routine from that tab, or someone asks Claude to delete it in the channel where it was set up. Session deletion itself is a beta endpoint, on the Enterprise plan with the Compliance API enabled.